Most days, the AI assistant in a gym-membership app answers with its standard instructions. For one trial run, the product manager wants different instructions, and the Java developer is about to clone the whole assistant to get them.

Claude Managed Agents offers a lighter option. The model, system prompt and tools are set on the agent object, which is created with `client.beta().agents().create(...)` in the beta namespace of the Anthropic Java SDK. A session, meaning one run that uses the agent, can override those settings by using the `agent_with_overrides` form of its `agent` field.

The override applies to that session only, so other members' sessions that reference the agent by its stored ID are unaffected by the trial. The agent must still exist before the session is created, because overriding settings does not remove the need for an agent.